In Claude's Rate Limits API, which belongs to the Admin API, `include_inherited` controls how much the workspace list endpoint `/v1/organizations/workspaces/{workspace_id}/rate_limits` reports. Left out, it defaults to `false`, and the response holds only the workspace's overrides, meaning limits set on that workspace itself. Set to `true`, it adds the values the workspace inherits from its organization, so a single request shows every applicable limit. The parameter is optional and must be a boolean. Any other value is rejected with a 400 error.